**Nobody touched this attestation and its `review_date` is months away, yet I have a `lapsed` activity. Bug?**

*I thought lapsing was about expiry.*

This is expected in Security posture. A `lapsed` activity in the Compliance API Activity Feed means that the attestation ended automatically because the control's check result, or its current value, differs from the one the attestation was saved on. It does not mean that the end date (`review_date`) passed.

Treat the activity as a prompt to review the control that it names, and keep in mind that it can come late. This sample query, which you translate into your SIEM's (security information and event management system's) language, catches it:

```sql
type == "org_security_control_attestation_updated"
AND action == "lapsed"
```